**Old sessions don't expire on a self-hosted Managed Agents server**

However old a session gets in self-hosted Claude Managed Agents, it remains in your database with its history, and archived sessions are no exception. Clearing them out is your job. Two details matter when you do it: the server may turn down the request for a session that is still running, and the ID of a removed session is retained. The operation that takes the session and its history out of the database is a session delete through the API.